**ai-crm-team**

`ai-crm-team` is a component of the AI CRM by MakeBox plugin in the Claude marketplace. Its role, as listed, is explanatory: it describes how an owner adds a colleague, allocates a paid seat, and assigns module permissions. These steps take place in the MakeBox MCP workspace. The plugin itself is for working with an authorized customer relationship management (CRM) location through MakeBox MCP.